**Annotated terminal session: requesting ZDR access for two AWS accounts**

An engineer is requesting zero data retention (ZDR) for end customers on Amazon Bedrock. A colleague is the admin who accepts Anthropic's terms, so the engineer works in the AWS CLI. Both accounts run in several regions, but the request is made one time per account. The per-region work comes later, when models are checked and the retention mode is set to `none` in accounts that have ZDR.

**Preparation.** The engineer confirms that the AWS CLI is version 2.42.0 or newer. The role has `sts:GetWebIdentityToken` and `sts:TagGetWebIdentityToken` and allows sessions beyond one hour, which matters because the session needs an hour or more remaining. The admin is at their desk, since the link will work for only an hour.

**First account.**

```bash
aws iam enable-outbound-web-identity-federation
```

This setting is how AWS confirms the account's ownership to Anthropic. AWS answers with a `FeatureEnabled` error, which means that federation was turned on earlier. The engineer continues:

```bash
aws bedrock start-trusted-access-program-account-application \
  --program-identifier anthropic-zdr-platform \
  --region us-east-1
```

The response contains an `applicationToken`. The engineer inserts it into `https://portal.anthropic.com/partner-login/aws#applicationToken=<application token>` and passes the link on as a secret, adding the account ID, the organization to sign in to and the linking steps. The admin opens the Verification Portal, is called away, and misses the 10 minutes allowed for linking in that browser. The engineer requests access in AWS again.

**Second account.** The access request returns `ResourceNotFoundException`. AWS doesn't offer the program to this account, so the engineer sends its AWS account ID to the Anthropic account team.